Late in the month, a real-estate listing generator stops working: every Claude API call fails with HTTP 400, though nobody changed the request code. The team suspects a malformed payload, but the error text points elsewhere. When usage reaches a spend limit that the organization set for itself, the Claude API answers with HTTP 400 and error type `invalid_request_error`.

The opening words of the message identify the case:

- `You have reached your specified API usage limits` for the organization's own limit
- `You have reached your specified workspace API usage limits` for a workspace limit

The message also says when access resumes. To get listings flowing before then, the team raises or removes the limit. The organization's limit is managed under Spend limits in the Claude Console (`platform.claude.com/spending/spend-limits`) and cannot be set above the usage tier's monthly cap.